**No Excel open in my agent session. Can Month End Closer still give me a workbook?**

It can, through the xlsx-author skill. That skill, one of five in the Month End Closer plugin in the Claude marketplace, produces a .xlsx file on disk instead of driving a live Excel workbook. It works headless, meaning that it writes the file without an open application to control. The skill is meant for exactly your situation: managed-agent sessions with no open Office app. What you get is a saved .xlsx file, not edits made inside a running Excel workbook.